**The cold-start interview in Claude for Legal**

The cold-start interview is the customization mechanism for Anthropic's Claude for Legal plugins, which are reference templates, and it is the first thing to run in any plugin. It asks how the practice works, reads the team's seed documents, and writes a practice profile that every other skill reads from. For the commercial plugin the command is:

```
/commercial-legal:cold-start-interview
```

The repository's README says that running it with five signed MSAs (master services agreements), a playbook and an escalation matrix makes the review skills noticeably sharper.